An upstream MCP server, in MCP tunnels on Claude Platform (research preview), is an MCP server that runs in your private network and that the proxy routes to. The proxy is Anthropic's routing component, which picks a destination from each request's hostname. Every upstream is exposed as one subdomain under your tunnel domain. The shorter term "upstream" means the same thing, as do "routed MCP server" and "tunneled MCP server".